`[Image #1]` is an example of the link that appears when Claude references an image in Claude Code. The link can be opened: `Cmd+Click` it on Mac, or `Ctrl+Click` it on Windows or Linux. Either action brings the image up in the default viewer, so you can see which picture Claude is talking about.